**Q: As I remember it, the plugin marketplaces an admin configures in Claude Desktop only affect Cowork. Still true?**

That is out of date. Claude Desktop v1.32352.0, released 2026-08-17, changed admin-configured plugin marketplaces in third-party (3P) deployments to apply to Code sessions as well as Cowork. These are the marketplaces listed in `allowedPluginMarketplaces`, a beta setting. The change included automatically installed plugins and required plugins. If you chose those plugins with only Cowork in mind, review the list, because from that version it reached members' Code sessions too.